**Slips to avoid when rotating a repository token in Claude Managed Agents (Java)**

Rotation here means giving a GitHub repository that is already mounted in a Managed Agents session a new authorization token. The Java SDK does it by updating the *resource*, the session's entry for that repository, through the beta client. The complete operation is short:

```java
import com.anthropic.models.beta.sessions.resources.ResourceUpdateParams;

var listed = client.beta().sessions().resources().list(session.id());
var repoResourceId = listed.data().get(0).asGitHubRepository().id();

client.beta().sessions().resources().update(repoResourceId, ResourceUpdateParams.builder()
    .sessionId(session.id())
    .authorizationToken("ghp_your_new_github_token")
    .build());
```

**Importing from the wrong package.** `ResourceUpdateParams` belongs to `com.anthropic.models.beta.sessions.resources`. The class used for mounting, `BetaManagedAgentsGitHubRepositoryResourceParams`, is one level up, in `com.anthropic.models.beta.sessions`.

**Swapping the two IDs.** The first argument of `update(...)` is the resource ID. The session ID goes inside the parameters, through `.sessionId(session.id())` on `ResourceUpdateParams.builder()`.

**Skipping the lookup.** A mounted repository has a resource ID of its own, and the update needs it. The code above obtains it by listing the session's resources and calling `asGitHubRepository().id()` on an entry.

**Trusting index zero without checking.** `get(0)` is correct when the repository whose token you want to replace is the first listed resource. On a session with several resources, select the entry for the intended repository.

**Copying the mount settings into the update.** The update shown here sets two things, the session ID and the new token. The URL and mount path are not repeated.

**Creating another session for the new token.** The rotation works on the existing session, so the `update` call is the step to take.